**Effort caps and automatic workflow planning**

An administrator, Beth, limits how high model effort can go on company machines. A developer asks whether that limit blocks ultracode, the Claude Code feature in which Claude plans a workflow for each substantive task.

The answer depends on the version. In Claude Code v2.1.284 or later, the `ultracode` setting doesn't change the session's effort level. That level comes from `effortLevel`, `modelSettings`, and the other effort sources. An effort cap such as `maxEffortLevel` lowers the level without turning ultracode off.

Before v2.1.284, `ultracode: true` ran the session at `xhigh` effort, and a cap below `xhigh` kept ultracode off. If Beth's cap sits below `xhigh`, developers need v2.1.284 or later to use ultracode. They also need dynamic workflows enabled and a model that supports `xhigh` effort.